**Deciding who types captions in a Zoom meeting**

The host of a meeting picks who may type manual captions, and can take that privilege back, in the Zoom Meeting SDK for Windows. Two values describe the change: a user ID, with 0 standing for the current user, and a boolean that grants when true and removes when false. A host who intends to do the typing personally would therefore pass 0 and true. The Zoom plugin's captions example (anthropics/knowledge-work-plugins) sends both values to the caption controller through `IClosedCaptionController::AssignCCPrivilege(userId, assign)`.

```cpp
// userId = 0 means current user
SDKError err = g_captionController->AssignCCPrivilege(userId, assign);
```